A technical writer is preparing the "supported browsers" page for a book club platform with embedded Zoom video. Members use everything from old laptops to iPhones, and she needs to state which versions can send HD video and show several faces at once.

Those features depend on SharedArrayBuffer (SAB), which Zoom Web SDKs require for sending 720p and for gallery view with multiple videos. The HD Video Resolution guide in the partner-built Zoom plugin, from Anthropic's knowledge-work-plugins repository, lists the minimum browser versions for SAB:

| Browser | Minimum version |
|---|---|
| Chrome | 68+ |
| Edge | 79+ |
| Firefox | 79+ |
| Safari | 15.2+ (macOS), iOS 15.2+ |
| Opera | 73+ |

The guide notes that Safari requires newer versions and may have limitations, so that caution belongs on her page. A supported browser is only one part, since SAB also requires the site's server to send Cross-Origin Isolation headers.